**Does the Claude side panel in Chrome ask before every single click? That sounds exhausting.**

Not by default. The Claude in Chrome side panel starts in a mode called "Automatically approve." In that mode Claude works continuously, reviews each action for safety, and pauses to ask you only when something needs your approval.

You can switch to a different mode, and you won't have to repeat the change: the side panel keeps your choice for future sessions. The Claude in Chrome permissions guide has more on this. Whichever mode you use, remember that the extension interacts with websites on your behalf and is still risky, even with Anthropic's safety classifiers.